Three downward clicks of the scroll wheel at the point 500, 400 on the screenshot are expressed in Claude's computer use toolset (`computer_toolset_20260801`) with this input:

```json
{"coordinate": [500, 400], "scroll_direction": "down", "scroll_amount": 3}
```

Here `coordinate` gives the position, `scroll_direction` the direction and `scroll_amount` the number of wheel clicks. An application recognizes the enclosing `tool_use` block as this action by the pair `"toolset_name": "computer"` and `"name": "scroll"`.